**An Agent Battle failure that the participant cannot fix locally**

One branch of Agent Battle troubleshooting ends with no local repair at all: the participant flags the facilitator and waits, and their bot reconnects by itself when service returns. The restart is done by the facilitator from a hosting dashboard. The test for this branch is a failing request:

```bash
curl $EVENT_URL/api/config
```

In the `cwc-fix` command of anthropics/cwc-workshops, this is the case of an unreachable event server.